**Grading instructions as a file or as text**

Instructions for grading an agent's outcome come in one of two forms on a deployment: a reference to a file, or the text itself. When they live in a file, its ID appears in `file.file_id`; when they are text, the wording appears in `text.content`. These two read-only branches belong to `rubric`, nested under `initial_events.user_define_outcome` in the `anthropic_beta_deployment` data source that the `anthropics/anthropic` Terraform provider offers.

```text
initial_events
  user_define_outcome
    rubric
      file
        file_id
      text
        content
```